**Typing the whole GUID feels like overkill. Are the first eight characters of my managed identity's object ID enough for `subject_prefix`?**

No. In an Anthropic federation rule for Microsoft Entra ID, never give `subject_prefix` a partial GUID or a wildcard. Such a rule authorizes every managed identity and service principal in your tenant to exchange tokens for Claude API access. Enter all 36 characters of the object ID. At full length, `subject_prefix` is equivalent to an exact `claims.oid` match on the same value, so either one pins the rule to your Azure managed identity. The Connect workload wizard in the Claude Console sets both fields when it creates the rule.